Sometimes the only traffic figure available for a Claude API application is its total request volume, with no usage data and no timestamps. A prompt cache hit rate can still be approximated. Convert the volume to requests per second, call that rate lambda, take the cache's time to live (TTL), and evaluate:

```
1 - e^(-lambda·TTL)
```

The value is the approximate hit rate. The method treats requests as Poisson arrivals, which is where it gets its name.